**I was told the Claude Office add-in can only connect directly to Foundry with the resource's API key. Is that true?**

No. The static `azure_api_key` is the normal route, but a keyless mode lets each user authenticate with their own Entra identity. Build the manifest with the `claude-for-msft-365-install` plugin's script, set `gateway_auth_source=entra` alongside `azure_resource_name`, and leave `azure_api_key` out:

```bash
node "${CLAUDE_PLUGIN_ROOT}/scripts/build-manifest.mjs" office manifest.xml \
  azure_resource_name=<your-foundry-resource> \
  entra_sso=1 \
  graph_client_id=<your-app-guid> \
  entra_scope=https://cognitiveservices.azure.com/.default \
  gateway_auth_source=entra
```

Here `graph_client_id` is your own Entra app, and the scope targets Azure's Cognitive Services resource. When `azure_api_key` and `gateway_auth_source=entra` are both present, the key is ignored.